**Q: A teammate told me the Zoom Video SDK for Windows only hands you raw frames and you have to draw participants yourself. True?**

That is mistaken. `IZoomVideoSDKUser`, the object representing a participant, offers two routes to that person's video. `GetVideoCanvas()` returns an `IZoomVideoSDKCanvas*` for SDK-rendered video, and `GetVideoPipe()` returns an `IZoomVideoSDKRawDataPipe*` for raw YUV frames.

Shared content follows the same pattern in the Windows API reference of the Zoom plugin in Anthropic's knowledge-work-plugins repository: `GetShareCanvas()` gives the SDK-rendered share and `GetSharePipe()` gives raw share frames. These four method names begin with a capital `G`, unlike `getUserID()` on the same object.

```cpp
IZoomVideoSDKCanvas* canvas = user->GetVideoCanvas();    // SDK-rendered
IZoomVideoSDKRawDataPipe* pipe = user->GetVideoPipe();   // raw YUV frames
```